During product launches, a fitness app's marketing team wants Claude quiet in its Slack war-room channel. The developer's draft reads every setting, flips one, and writes them all back, for fear of wiping the channel's custom instructions.

That round trip isn't needed. The Claude Tag API, which manages Claude's Slack settings, accepts partial updates: send the channel's ID, which starts with `slch_`, and only what should change. The API is in beta and available to Claude Enterprise organizations only. With the Python SDK and an Enterprise Admin API key in `ANTHROPIC_API_KEY`:

```python
client = anthropic.Anthropic()

channel = client.beta.organization.claude_tag.slack_channels.update(
    "slch_011CZkZmRt4vNq8sHbYw2KdX",
    settings={"enabled": False},
)

print(channel.settings.enabled)
```

Setting `enabled` to `false` turns Claude off in that channel, and the instructions and other settings stay untouched. In C# and Go the field is spelled `Enabled`.